**Logging rate-limit state alongside Claude's reply**

A batch job written in PHP might record rate-limit headers after each request while still using the reply itself. No second request is needed for that. With the Claude API PHP SDK, send the call through `->raw`, pull the headers out with `getHeaderLine()`, and obtain the ordinary message from `parse()`.

```php
$response = $client->messages->raw->create([
    'model' => 'claude-opus-5-6',
    'maxTokens' => 1024,
    'messages' => [['role' => 'user', 'content' => 'Hello']],
]);

$remaining = $response->getHeaderLine('anthropic-ratelimit-requests-remaining');
$reset = $response->getHeaderLine('anthropic-ratelimit-tokens-reset');
$message = $response->parse();
```